Omar, an independent consultant, cancelled a project-tracking service and no longer wants it attached to his Claude account at all. Signing Claude out is not enough for him.

What he wants is **Remove**. The service was added as a connector, a link that lets Claude find information and take actions in an outside app. Omar opens claude.ai/customize/connectors/yours, selects the connector, opens the three-dot menu on its page, and selects **Remove**. The connector is then off his account. **Disconnect**, by comparison, signs Claude out and leaves a **Connect** option on the page for later.

His client Sofia has a similar cleanup to do for her whole company, which is on a Claude Team plan. On Team and Enterprise plans, removing a connector for the organization is done by an Owner, from **Organization settings > Connectors**. Sofia either does it there as an Owner or asks one.